# How to create, read, change and remove a memory in a Bedrock memory store with Go

The Anthropic Go SDK (anthropic-sdk-go) manages the memories inside a Bedrock memory store through a beta service, `client.Beta.Bedrock.MemoryStores.Memories`. Of its five methods (`New`, `Get`, `Update`, `List`, `Delete`), this guide uses the four that work on a single memory. The code assumes an existing `client`, a `ctx`, and parameter structs already filled in.

**1. Create the memory.** Pass the store's ID to `New` with an `anthropic.BetaBedrockMemoryStoreMemoryNewParams`. The SDK sends `POST /v1/memory_stores/{memory_store_id}/memories`.

```go
created, err := client.Beta.Bedrock.MemoryStores.Memories.New(ctx, memoryStoreID, newParams)
```

**2. Read it back.** `Get` takes the memory's ID and an `anthropic.BetaBedrockMemoryStoreMemoryGetParams`, and it issues `GET /v1/memory_stores/{memory_store_id}/memories/{memory_id}`.

```go
fetched, err := client.Beta.Bedrock.MemoryStores.Memories.Get(ctx, memoryID, getParams)
```

**3. Change it.** Call `Update` with the memory's ID and an `anthropic.BetaBedrockMemoryStoreMemoryUpdateParams`. The request goes to the same path as `Get`, and the HTTP method is POST: `POST /v1/memory_stores/{memory_store_id}/memories/{memory_id}`.

```go
updated, err := client.Beta.Bedrock.MemoryStores.Memories.Update(ctx, memoryID, updateParams)
```

**4. Remove it.** `Delete` accepts the memory's ID and an `anthropic.BetaBedrockMemoryStoreMemoryDeleteParams`, then sends `DELETE /v1/memory_stores/{memory_store_id}/memories/{memory_id}`.

```go
deleted, err := client.Beta.Bedrock.MemoryStores.Memories.Delete(ctx, memoryID, deleteParams)
```

Each call returns a pointer and an `error`. In the first three steps, `created`, `fetched` and `updated` all have the type `*anthropic.BetaManagedAgentsMemory`. The last step differs, because `deleted` is a `*anthropic.BetaManagedAgentsDeletedMemory`. The remaining method, `List`, enumerates the memories of a whole store.